**My volume, CPC and difficulty numbers come from different places and may not mean the same thing. I gather the Keyword Research Skills plugin from Automations.app has something for that?**

It does: the keyword-metrics-methodology skill. According to the plugin's Claude marketplace listing, this skill reconciles five things: keyword volume, CPC (cost per click), difficulty, first-party performance, and forecast methodology. It is described as doing so without mixing incompatible definitions, which is the concern you raise about figures that share a name but may be defined differently. Like the rest of the 12 skills in Automations.app's plugin for SEO and PPC, it is listed as read-only.